A tutoring chat that only ever appends messages leaves its history identical from one Claude Messages API request to the next. Whatever the previous request wrote to the prompt cache therefore still matches, and it stays within reach provided the new turn contributed fewer than 20 blocks. At 20 or more added blocks, the earlier write is missed. For conversations that stay under that figure, placing the `cache_control` breakpoint on the final block of each request works.